**Turning the direct Create a Memory path into a Google Cloud path**

To move a request that adds a memory (a text document in a memory store) from the direct Claude API to Google Cloud (Anthropic managed), keep the path `/v1/memory_stores/{memory_store_id}/memories` as it is and place a longer segment in front of it. That segment carries the project, the location, which is `global` in Anthropic's example, and the workspace. The combined path for this beta Create a Memory call on `claude.googleapis.com` reads:

```
/v1/projects/{project}/locations/global/workspaces/{workspace_id}/invoke/v1/memory_stores/{memory_store_id}/memories
```

Everything up to and including `/invoke` is the Google Cloud prefix.